Wei builds a bot that fixes failing tests in pull requests. He is moving it to Claude Opus 4.7 and has been guessing at how hard the model should work on each request, copying a setting from the old configuration.

The setting is `output_config.effort`, and the `migrate` subcommand of the `claude-api` skill recommends a starting value for the target model. This step is called effort calibration. For coding and agentic use cases on Claude Opus 4.8 and Claude Opus 4.7, the recommendation is `xhigh`, which matches Wei's bot. With Claude Opus 5 as the target, the recommended starting point is that model's default, `high`.

Wei types `/claude-api migrate` in Claude Code, where the skill is bundled, with the scope and target model in his prompt. The value he gets is a starting point.